Professor Adeyemi supervises a law school clinic where a new group of students arrives each term. She has to bring them up to speed, decide how much help they get, watch deadlines, and pass open cases to the next group.

Anthropic's Claude for Legal repository includes the `legal-clinic` plugin for this work. It provides professor setup and a student semester ramp. A supervisor guide is kept per practice area and carries a pedagogy posture, one of assist, guide or teach. Intake is structured and spots issues across practice areas, and deadline tracking comes with malpractice-aware caution. For written work, the plugin supplies memo scaffolds and client letters, both routine and plain-language. Semester handoffs cover the end-of-term transfer.

According to the README, the plugin is built within ABA Formal Op. 512. Its outputs, like those of every plugin in the repository, are drafts for attorney review.